Implicit dependencies in a COBOL system, as Anthropic's article on COBOL modernization explains them, include shared data structures, file operations that create coupling between modules, and initialization sequences that affect runtime behavior. Static analysis does not reveal them, because they involve data shared through files, databases or global state. Anthropic identifies them as exactly what makes COBOL modernization risky. Automated discovery by AI matters, in its account, because it finds these hidden relationships before they cause problems during migration.